**`applies_to_all_workspaces`**

`applies_to_all_workspaces` is a boolean attribute of an Anthropic federation rule, the authorization rule that binds an external OIDC identity to Anthropic. It is read-only on the `anthropic_federation_rule` Terraform data source. When true, the rule is enabled for every workspace in the organization, including workspaces created after the rule. In that case `workspace_ids` is ignored at exchange time, although the list may still be non-empty.